Two regional library systems license the same donation-cataloging software, which reads a donor's typed list and produces title, author and condition fields. One library runs on Microsoft's cloud, the other on Google's. The software's developer is writing a proposal and needs to know whether the field extraction is a finished feature in both places.

That extraction is done with Claude's structured outputs: the request includes a JSON schema, and Claude's response follows it. On Microsoft Foundry, structured outputs are stable. Google's side has two variants, Claude Models on Google Cloud (Anthropic managed) and Claude Models on Google Cloud (Google managed), and the feature is stable on both of them. The proposal can list structured outputs as stable for each library, whichever Google Cloud variant the second one picks.